For SRE or incident response work in an Agent SDK workshop breakout (`anthropics/agent-sdk-workshop`, Python), an agent can check services with `get_service_status` and `query_metrics`, pull alerts with `get_recent_alerts`, and use runbooks through `search_runbooks` and `read_runbook`. The files behind this group of tools are `services.json`, `alerts.json` and `runbooks.json`. These five pre-built tools make up the `ops` tool category, selected through `TOOL_CATEGORIES` in the breakout's `config.py`.

```python
TOOL_CATEGORIES = ["ops"]
```